An agent's code, running in a sandbox in self-hosted Claude Managed Agents, can use whichever credential the sandbox holds to call the server. If an environment key were there, for example, the code could read events and post tool results in every session in that environment. The restrictions placed on the person who started the session don't stop this, because they cover only requests sent with that person's own token. Those restrictions are the caller's role.